# Glossary: five terms for Workload Identity Federation on Claude Platform

**Workload Identity Federation (WIF).** A way for workloads to authenticate to the Claude API using short-lived OpenID Connect (OIDC) tokens. Those tokens are issued by an identity provider (IdP) that the organization already runs, which can be AWS IAM, Google Cloud, or any standards-compliant OIDC issuer.

**The three resources.** No workload can federate until a service account, a federation issuer and a federation rule exist in the Claude Console. Read together, they make one statement: "tokens signed by issuer X, with claims that look like Y, may act as service account Z."

**Service account (`svac_...`).** The Z in that statement. It is a named identity for software rather than for a person, and it lives at the organization level. A federated token acts as a service account, and so does a service account key. It cannot log in to the Console, and it has neither an email address nor a password.

**Federation issuer (`fdis_...`).** The X. It is the record that registers an OIDC identity provider with the organization, telling Anthropic that JWTs signed by this provider may assert workload identity. It holds two settings. The issuer URL is the exact `iss` claim value found in the provider's JWTs, such as `https://oidc.eks.us-west-2.amazonaws.com/id/EXAMPLE` or `https://token.actions.githubusercontent.com`. The JWKS source says how Anthropic obtains the public keys that verify signatures.

**Federation rule (`fdrl_...`).** The link between X and Z, and the place where Y is written down. A rule binds an issuer to a service account. It lists the match conditions that an incoming JWT must satisfy, names the target (the service account that a matched JWT maps to), and sets the OAuth scope and token lifetime that apply on a match.